**Q: My parser expects every field to be present, null at worst. But the Claude Tag keys aren't in the JSON at all. Did I forget a parameter?**

No parameter controls this. Get Activity Summaries (`GET /v1/organizations/analytics/summaries`, Claude Enterprise) omits `claude_tag_daily_active_user_count`, `claude_tag_weekly_active_user_count` and `claude_tag_monthly_active_user_count` from the response entirely on deployments that do not offer Claude Tag reporting. These fields, which count Slack users active in Claude Tag, are optional, so your parser has to accept three states: a number, null, or an absent key. Null appears on a day with no measured value, when Claude Tag data cannot be read for the request, or when the response is scoped to an RBAC group.